A backend developer has used code execution and web search in her Messages API agent, and she knows about computer use. Now a product manager asks for a new capability that none of those three covers. She assumes that they are everything Anthropic offers and opens a blank file to write a custom tool.

That assumption is wrong. Anthropic provides more tools than code execution, web search and computer use, and its Tool reference lists them all. Before writing and running a tool of her own, she can open the Tool reference and check whether one of the Anthropic-provided tools already matches the request. For guides and code examples on building with tools, the Claude Cookbook has a Tools category.